`thinking-display-titles-2026-12-01` is the beta header that unlocks thinking titles on the Claude Messages API. A thinking title is a brief status line, streamed during Claude's reasoning, that names the work in progress. The feature is in beta and covers select models, among them Claude Opus 5.6, Claude Sonnet 5.6 and Claude Haiku 5.5. Every request that wants titles has to carry the header. A request that sets `thinking.display` to `"titles"` and leaves the header out returns a 400 error.